Sailors at a marina read a morning briefing that Claude writes from wind and tide figures. The developer has opened the streaming connection from Rust and now needs to pull pieces off it one after another, stopping cleanly once nothing remains.

A Claude API Rust SDK stream delivers events, and `try_next()` fetches the next one. Bind the stream with `let mut stream`, then await `try_next()` in a `while let Some(event)` loop:

```rust
let mut stream = client.messages().create_stream(params).accumulate().await?;
while let Some(event) = stream.try_next().await? {
    if let Some(text) = event.text_delta() {
        print!("{text}");
    }
}
```

Every iteration handles a single event. When there are no more events, the pattern stops matching and the loop exits, so no counter or end marker is needed. The `?` passes a failure up to the caller; the SDK doesn't retry a stream that has started.